**Decision guide: questions to ask before running Claude on AWS**

According to Anthropic's webinar "Enterprise Transformation with Claude on AWS: Paths to Production," no one route to Claude on Amazon Web Services (AWS) serves every company. The webinar ties the choice to three factors: the compliance team's needs, the tools that engineers already use, and the number of people across the company who need access. The questions below connect what a company wants to three of the paths that the webinar presents.

**Does the team want frontier developer features from day one?**
Anthropic says that Claude Platform on AWS was built for such teams. It opens the full Anthropic API to developers, and AWS takes care of billing and sign-in.

**Does the company want the complete Claude Enterprise product, billed through AWS?**
Claude Enterprise in AWS Marketplace is the full product. It comes with SSO (single sign-on), admin controls and native integrations. Both seats and usage are billed through AWS.

**Should prompts and outputs from the desktop app remain inside the company's AWS boundary?**
Claude Desktop on Amazon Bedrock is the path described for this. The Claude desktop app is pointed at the company's own Bedrock, and as a result the prompts that people send and the outputs that come back stay within that boundary.

The webinar also presents a fourth path, Claude on Amazon Bedrock, in which Claude is served by AWS.